The volunteer who looks after a food bank's website has no software budget. Before adding automated code review to her work in Claude Code, she wants to know what it costs, whether it will run on her project, and what she must set up.

The CodeRabbit plugin's listing in the Claude marketplace answers all three questions. The plugin is free to use, so the missing budget is no obstacle. It works within any Git repository, and since the website's code is already tracked with Git, her project qualifies. There is one prerequisite: she must install the CodeRabbit CLI, its command-line tool, and authenticate it before using the plugin. Installing alone is not enough, as both steps are required. With them done, she runs `/coderabbit:review` in Claude Code to review her changes.